"Please keep going" is the message that a genealogy research agent, written in Go, injects whenever Claude's turn comes back paused. The developer dislikes seeing that invented line in the family-history transcript and wants a cleaner way to pick the work back up.

The agent uses the SDK thread helper for message threads, a beta feature of the Messages API (header `message-threads-2026-08-12`) that holds the conversation on the server so each turn uploads only what is new. The helper resumes a `pause_turn` response when the send method is called with no messages, so no filler text has to enter the conversation.

The method's name depends on the SDK language. In Go and C# it is `Send()`, in Ruby it is `send_message()`, and in the other SDKs it is `send()`. For this agent, the fix is to call `Send()` without any messages after a `pause_turn` response.